Board-game designers submit prototypes to a service in which Claude Opus 5.6 writes the full rulebook, glossary and scenario list. Big games overflow one response. The operator has accounts on AWS and Azure and needs to know where this model can finish a cut-off rulebook.

Resumable Messages, a beta that needs the header `resumption-2026-10-08`, let a single assistant turn span several requests: the API returns a resumption token at the pause, and the client sends it back with the complete blocks. Among the operator's choices, Claude Platform on AWS lists Claude Opus 5.6 for the feature. Amazon Bedrock, Amazon Bedrock (bedrock-runtime) and Microsoft Foundry (hosted on Azure) don't list it. Those three list Claude Opus 5.5, with both Bedrock offerings excluding AWS GovCloud and bedrock-runtime working through InvokeModel only.